A Claude Tag working session, the session Claude runs in a Slack thread for a task, reads new replies in that thread as it works. Checking on it therefore takes only a reply in the same thread while the session is running. A short question such as "how's it going?" is enough for a check-in.